**Zoom Contact Center App: which calls read the engagement, and which events report changes?**

The Web Reference Map in the contact-center skill of the Zoom plugin, from Anthropic's knowledge-work-plugins repository, lists five names for a Contact Center App under "Engagement APIs/Events". Two are APIs: `getEngagementContext` and `getEngagementStatus`. The other three are events:

- `onEngagementContextChange`
- `onEngagementStatusChange`
- `onEngagementVariableValueChange`

Context and status each appear twice, once as a `get` API and once as an `on...Change` event. Variable values appear only as an event, `onEngagementVariableValueChange`, and the map lists no matching `get` call for them. The map gives names only, without parameters or payloads.